**An exception when deferring tools in bulk**

Code that walks a `tools` list and marks each definition for on-demand loading has to skip one entry: the one Claude uses to search. In Python:

```python
for tool in tools:
    if tool["name"] != "tool_search_tool_bm25":
        tool["defer_loading"] = True
```

In the Claude API, at least one tool must remain non-deferred, and `defer_loading: true` is never allowed on the tool search tool. The rule covers `tool_search_tool_bm25_20251119` and `tool_search_tool_regex_20251119` alike, both available on Claude 4.5 and later models.